The saving from a brevity cap has a simple source: replies get shorter. In a Claude prompt, such a cap limits reply length, and that makes it a reply-quality tradeoff and not a free win. Whoever owns the app should be told about the tradeoff. The way to report it is to flag the change in median reply length next to the cost saving, so that both are judged together.